**Turning a local image file into a string for Claude**

To send Claude a picture stored on disk as base64 with the Anthropic Python SDK, the file has to become a text string first. Three steps do it in Python: read the raw bytes with the file opened as `"rb"`, pass them to `base64.b64encode`, and call `.decode("utf-8")` on the encoded output.

```python
import base64

with open(image_path, "rb") as image_file:
    base64_string = base64.b64encode(image_file.read()).decode("utf-8")
```

The Claude Cookbook's transcription recipe wraps these same steps in a function named `get_base64_encoded_image`.